The Koko safety plan, a digital tool among the crisis resources shown in Claude, can be completed while a person is waiting to speak with a crisis helpline responder. It is a short personal guide covering warning signs, ways to cope, people to reach out to and ways to make surroundings safer. Making one takes about five minutes and needs no account. The plan is not a substitute for crisis support.